The ZoomInfo plugin has Claude orchestrate a set of ZoomInfo tools. Some of them search companies and contacts, and others enrich either kind of record with firmographics (descriptive data about a company) and verified contact details. The tools also find lookalikes through machine learning (ML) similarity matching, surface buyer intent and real-world business scoops, and return AI-ranked contact recommendations.